**Q: Spotify Ads API plugin: customer lists, lookalikes. Supported?**

Both are, through the `audiences` component. In the Spotify Ads API plugin, listed in the Claude plugin marketplace, `audiences` manages Spotify Ads API audiences. For customer lists, it can upload a list or replace one. It creates lookalike audiences, and it also creates custom audiences of two kinds, those based on web events and those based on ad engagement. For audiences that already exist, it can list them, get one, or edit one. The component can also inspect eligible datasets.